**Q: A colleague told me Clay throws away whatever it has built and starts from nothing every time. Is that a fair description?**

A: Not as Kareem of Clay put it. In "The Claude Code guide for startups" (August 20, 2026), he described repeated building: "you build it and then you build it again and then you build it again. And then the fourth time you build it, you know everything that's needed and you get it right." He then drew the distinction your colleague missed: "And so we don't necessarily throw away things. We just rebuild it: and this time with more clarity." The guide quotes him under its fourth rule, "Build for rebuilding," which covers how startups respond to shifting model capability.